**Statements that vanish from the published types**

A statement can disappear from the published types of `@anthropic-ai/sdk` because of its doc comment, and even an `import` placed beneath a file-header comment is affected. When the removal breaks the built declarations, or the generated tests checked against them, the failure shows up in:

```sh
./scripts/lint
```

The cause is a loosely applied `@internal` tag, which the CLAUDE.md of anthropic-sdk-typescript restricts to declarations that no published type refers to.